`couchbase-mcp-setup` is the configuration skill in the Couchbase plugin for Claude. It guides a user through configuring the Couchbase MCP server in their coding agent. One case it is meant for is a Couchbase MCP server that is installed but whose connection fails. The skill also concerns the `CB_*` environment variables.